A build engineer is compiling an inventory of third-party code inside her team's dependencies. While reading the GitHub repository anthropics/anthropic-sdk-typescript, she finds a folder with its own license file and wants to know where that code came from and who holds the copyright.

The folder is `src/internal/qs`. Its README says it is a vendored version of neoqs, meaning a copy of that project kept directly inside the repository. neoqs is a TypeScript rewrite of qs, a query string library. The file `src/internal/qs/LICENSE.md` contains the BSD 3-Clause License, with this notice:

```
Copyright (c) 2014, Nathan LaFreniere and other contributors All rights reserved.
```

Her inventory entry therefore lists the path `src/internal/qs`, the origin neoqs (a rewrite of qs), the BSD 3-Clause License, and the 2014 copyright of Nathan LaFreniere and other contributors.